**We're on Claude Sonnet 5.6, which is very recent. Surely the Claude Opus 5.6 request rules only matter to teams on old models?**

They apply to you too. The rules hold whichever model your Messages API code comes from, and a request that breaks one can return a 400 error. There are nine areas to check:

- Meet the data retention requirement.
- Omit `thinking` or set its type to `"adaptive"`.
- Keep earlier turns unchanged when sending thinking blocks back.
- Use the `tool_choice` type `auto` or `none`.
- Omit `temperature`, `top_p` and `top_k`.
- Don't end `messages` with a prefilled assistant turn.
- Declare `computer_toolset_20260801` for computer use.
- Pick a supported advisor for the advisor tool (beta).
- Name only permitted fallback models in `fallbacks` (beta).